**Q: Is the Anthropic Terraform provider a complete wrapper around the Admin API? I'd love to delete our admin scripts.**

Keep some of them. The provider's organization resources call the Admin API, but they cover only part of it:

- Workspaces and membership: `anthropic_workspace`, `anthropic_workspace_member`
- Service accounts: `anthropic_service_account`, `anthropic_workspace_service_account`
- Federation: `anthropic_federation_issuer`, `anthropic_federation_rule`, `anthropic_federation_rule_workspace`
- Encryption keys: `anthropic_external_key`
- OpenTelemetry destinations: `anthropic_telemetry_destination`

For the rest of the Admin API, you call it directly. Developer API keys, invites and usage reports are examples. A script that creates workspaces or federation rules can move into Terraform, while one that sends invites or fetches usage reports has to stay.